**What shared single sign-on leaves to each organization**

Shared single sign-on between Claude organizations, set up by naming the same Primary Owner when requesting the Enterprise Admin Console for Claude Desktop 3P, doesn't settle everything about membership. Administrators still make two choices for each organization: how people join it, and which identity provider groups it uses. The new organization for the console and an existing Claude organization each get their own answers.